# How to turn on task retention in Claude Desktop

Task retention removes idle tasks automatically. It applies only when Claude Desktop runs in third-party mode, on version 1.52386.0 or later.

1. **Pick the key name for your app versions.** The key is `taskSessionRetentionDays`. Before version 19.28495.0 its name is `coworkSessionRetentionDays`, and later versions accept both names.

2. **Choose a period.** Use a whole number of days between 1 and 3,650. Tasks inactive for that long are deleted along with their uploads and outputs. Projects and memory remain.

3. **Warn users before you deploy.** Deletion can begin soon after the app receives the period. Pinning does not save a session, because pinned sessions are deleted like the rest. Opening a session or a project counts as use, although older versions of the app do not count it.

4. **Set the value.** For a 60-day period:

```
taskSessionRetentionDays = 60
```

5. **Interpret leftovers correctly.** Some idle items stay by design. A task's artifacts are kept, and so are unlisted background tasks, sessions under a different computer login or organization ID, and sessions running or on screen in the active window. Chats and tasks are also kept when their project was used within the period or has a scheduled task on. The runs of that scheduled task are kept only while the project coordinator is on and able to run. These are examples, and they apply equally to `chatSessionRetentionDays`, the matching key for chats.

6. **If nothing at all is deleted, check the value.** An unset key means no deletion, and an unreadable value has the same result.